**Objections framework in `subpoena-triage`**

The objections framework is Step 5 of the `subpoena-triage` skill in Anthropic's litigation-legal plugin (claude-for-legal repository). Claude is told to draft a structured outline of which objections apply and why, not the final objections letter. The user finalizes it, often with outside counsel. Every objection has three parts: its legal basis, with a pinpoint citation from the rule researched in Step 0; its specific application to the subpoena's categories and custodians; and a strength rating of strong, reasonable or weak.